Priya manages operations at a furniture retailer. She uses Claude every day and wonders whether there is an add-on that could take on the role of a data analyst, something she could put a business question to and get an answer back. A colleague mentions that ThoughtSpot makes one, but cannot remember what it is called or where to find it.

The plugin is ThoughtSpot Spotter, made by ThoughtSpot and listed in the Claude marketplace. Its tagline matches what Priya described: "Your AI data analyst, from question to trusted insights." That line is the listing's own description of the product, which presents Spotter as an analyst that starts from a question and ends with insights.

To find it, Priya goes to claude.com/marketplace/plugins/thoughtspot-spotter. The page shows the name, the tagline, a short description, a list of tools and an "Add to Claude" link, which opens in a new tab.